`read_only_repositories` lists the GitHub repositories that one Claude Tag Bundle lets Claude read without writing, as managed through the Claude Tag API (beta, Claude Enterprise only). The list does not cancel grants made by other Bundles. In any Slack channel where another Bundle grants write access to the same repository, Claude can still write to it.